**Q: I run operations and can't program at all. I assumed that automating request intake or approvals in Asana would mean getting a developer involved. True?**

A developer isn't needed for this, going by Asana's Claude Marketplace listing. Asana has a tool called AI Studio for building AI automations, and the listing says that no code is required. It names four kinds of automation that can be built there: intake, routing, approvals, and status updates. Both of the things you mention, intake and approvals, are on that list.